**OAuth metadata copy: no manual clearing for MCP tunnel connectors**

The saved OAuth metadata copy is what Claude holds for an MCP tunnel connector in Claude Enterprise after reading the metadata. You can't clear it. An edit to the published metadata therefore reaches the connector only when Claude reads the metadata again, which happens at a sign-in. The issuer and the endpoints entered in a Tunnel OAuth configuration fall outside its reach, because the saved copy has no effect on those values.